**Declaring that an MCP client can list roots**

When a Model Context Protocol (MCP) client supports listing roots, it signals this by including one field in its capabilities, with an empty object as the minimum baseline value. Protocol version 2026-07-28 deprecated this capability under SEP-2577, though the specification keeps it for no less than twelve months. In the 2026-07-28 schema the field is `roots` in the `ClientCapabilities` interface, and the baseline declaration looks like this:

```json
{
  "roots": {}
}
```